When compliance or data-residency requirements call for agent execution on infrastructure that a team controls, the fitting option is a self-hosted sandbox. When the need is a secure place to run, with packages already installed and the network reachable, an Anthropic-managed cloud sandbox provides it. Both options are part of Claude Managed Agents, the beta harness for running Claude as an autonomous agent.